Priya runs operations software for a tutoring company, and two internal apps call Zoom from the same Pro account. When both run in the morning, calls start failing, even though each app alone seems modest. She wants to know how much throughput she really has.

The `build-zoom-rest-api-app` skill in the partner-built Zoom plugin (anthropics/knowledge-work-plugins) states that Zoom REST API rate limits are per-account and shared across all apps. Her two apps therefore draw from one pool. The skill lists limits by plan for Light, Medium and Heavy requests:

- Free: 4/sec Light, 2/sec Medium, 1/sec Heavy
- Pro: 30/sec Light, 20/sec Medium, 10/sec Heavy
- Business+: 80/sec Light, 60/sec Medium, 40/sec Heavy

On Pro, her apps together have 10 Heavy requests per second. The skill also cautions that limits can vary by endpoint, and it points to `concepts/rate-limiting-strategy.md` for strategies.